# Worked example: review rules for a release branch

A team uses Claude Code's Code Review service and keeps `REVIEW.md`, its review-only instructions, on the protected default branch `main`. A long-lived branch, `release-2`, has its own version of `REVIEW.md` with extra checks, and the team wants pull requests into `release-2` to be reviewed with that version.

**First attempt: a classic rule.** The team adds a classic branch protection rule to `release-2`. Reviews keep using the copy on `main`. A classic rule counts as protection for the default branch only, where a ruleset is also accepted; for any other branch, Code Review recognizes nothing but a ruleset.

**Second attempt: a ruleset with one approval.** The team creates a ruleset for `release-2` and turns on **Require a pull request before merging** with one required approval. On the default branch that would be sufficient. On a non-default branch the rule has one more condition: approvals must be dismissed on a new push, or the last push must be approved. The ruleset doesn't count yet.

**Third attempt: the missing setting.** The team sets the ruleset to dismiss approvals on a new push. Turning on **Restrict updates** would have been the other way to make the ruleset qualify.

**Result.** A pull request that targets `release-2` now has a base branch that a ruleset protects, so Code Review reads that branch's copy in place of the one on `main`. The review receives the root `REVIEW.md` from `release-2`, the files that it includes with `@` lines, and most subdirectory `REVIEW.md` files on that branch.